An IT administrator at a university runs a script that creates Zoom accounts in bulk before term starts. Partway through, Zoom begins turning away requests for being too frequent, and she wonders how many she is allowed and how to pace them.

According to the `build-zoom-rest-api-app` skill in the Zoom plugin of Anthropic's knowledge-work-plugins repository, Zoom REST API rate limits are plan-based, so the allowance depends on the plan. The skill's `concepts/rate-limiting-strategy.md` file covers limits by plan, retry patterns and request queuing, and it also addresses per-user limits.

For someone hitting rate limits, the skill lists three files in order:

1. `concepts/rate-limiting-strategy.md` for limits by plan and strategies
2. `references/rate-limits.md` for detailed tables
3. `troubleshooting/common-issues.md` for practical solutions

She can look up her plan's limits there, then add retries and a request queue to the script.